**Q: First week writing internal tooling for our Claude setup. Where does a script that administers the organization even begin?**

It begins with a credential. Managing a Claude organization from code is a two-step job. Step one is getting an Admin API key or token, the credential a program uses to manage either a Claude Console organization or a Claude Enterprise organization. Step two is calling whichever API matches the task:

- The Admin API handles members, plus workspaces and Developer API keys in Claude Console or groups in Claude Enterprise.
- The Usage and Cost Analytics API reports token usage and cost.
- The Analytics APIs report Claude Code use or how people use Claude in Claude Enterprise.
- The Compliance API reads activity records, and in Claude Enterprise it also reads chats and files.